**Is MCP's `ttlMs` in seconds?**

*I was about to put 60 in `ttlMs` to get a minute of caching, and I assumed clients are then forced to cache. Right?*

Neither assumption holds. In SEP-2549, the Final Model Context Protocol (MCP) proposal created 2026-04-09, `ttlMs` is measured in milliseconds, so 60 means 60 milliseconds and one minute is 60000. The minimum value is 0. It is also a hint from the server: it states how long the client MAY cache the response before re-fetching, which permits caching without demanding it. The semantics are analogous to `max-age` in the HTTP `Cache-Control` header. Check the current MCP specification for requirements that changed after the SEP was finalized.